A developer who wonders whether there is still space to help with the Model Context Protocol's main priorities will find that there is. As of the roadmap update of 2026-11-16, every priority area is open to additional contributors, and none is left without a group: where a Working Group does not exist yet, one is forming. Someone interested in redesigning the `tools/call` result shape, for instance, would look to the Core Primitives Working Group, which is forming in this period. These statements come from the MCP roadmap, a plan whose items can change or be deferred.